Getting an M5Stack device back to UIFlow's stock launcher after Claude Buddy provisioning takes two commands in the device REPL: `os.remove('/flash/main.py')` followed by `machine.reset()`. There is no need to look for a `boot_uiflow.py` backup, since none was made; the bundle adds a `main.py` under `/flash/` and leaves UIFlow's own `boot.py` as it was. For a full reset that also covers the firmware, run the onboarding again and omit `--apps`. Both routes are documented by the m5-onboard skill in Anthropic's cwc-makers plugin.